**Error handling in the MCP Tasks Extension (SEP-2663)**

SEP-2663, the Model Context Protocol's Tasks Extension proposal (created 2026-04-27, Final status), lets a server answer `tools/call` with an asynchronous task handle that the client polls for the eventual result. It defines two ways to report errors. Protocol errors are standard JSON-RPC errors, used for protocol-level issues. Task execution errors arise while the underlying request runs, and they are reported through the task's status. The SEP is kept as a historical record of the accepted design, so the current MCP specification governs where requirements have since changed.